A systems administrator has just enabled data moves for staff and starts building a deployment package to roll the change out to three hundred laptops. She can stop. After **Export and import between computers** is turned on in the Claude for Government admin portal, nothing needs to be pushed to devices. This is the setting that lets members export their Claude Desktop data as a zip file and import it on another computer.

Claude Desktop checks for changes when it launches and also while it runs, so it picks up the new setting by itself. The visible sign on a member's machine is the Export button, which appears on the Import and export page once the setting is on.